A finance lead at a hostel group is reviewing an agent demo and asks a pointed question: when the chat shows a calendar of how full each property is, who produced those numbers?

In the travel example of Anthropic's anthropics/commerce-agents repository, the answer is in `api/occupancy.py`. That file registers `present_occupancy_calendar`, which shows the supplier's occupancy calendar in the merchant portal. The work is split in two. The agent names the stays to show and a date window. Every figure on the calendar comes from `get_occupancy_calendar`, so the agent chooses what to display but does not supply the numbers. In this demo the data behind the portal's calendar is the fixture file `merchant_occupancy.json`. She can see the calendar in context by asking the portal which two stays are pacing soft and how the soft stretch looks.